# Troubleshooting: Claude Joined a Slack Channel and No Inviter Is Logged

**Symptom.** Slack's audit log shows that the Claude app, installed for Claude Tag, joined a public channel. No inviter appears, and nobody recalls running `/invite @Claude` there.

**Cause.** Claude added itself with its `channels:join` scope. Slack records such a join as the Claude app and shows neither the button a member selected nor the pattern that matched. Claude uses the scope only in specific situations, and outside them it does not join channels on its own.

**Check what members did.**

- Someone selected **Add to channel** on a channel Claude suggested in a direct message.
- Someone selected **Approve and post** on a message Claude drafted in a direct message for a public channel it wasn't in. Approval makes Claude post the message and join the channel.
- The person who connected the workspace picked the channel in a weekly suggestion message.

**Check what an Owner configured.** An Owner of the Claude organization can set auto-join channel patterns, which make Claude join a public channel whose name matches at the moment the channel is created or renamed. If the join came right after a creation or a rename, ask the Owner about these patterns.

An older channel that was never renamed can also be joined this way. When an Owner adds a channel-name prefix for on-call, Claude joins matching public channels that already exist.

**Limit to keep in mind.** The `channels:join` scope works for public channels only. Claude cannot use it to add itself to a private channel, whether the trigger is a member's selection or an auto-join pattern.